**Migration note: keeping traces connected when Java code moves from raw HTTP to the Anthropic SDK**

A Java service that builds its own HTTP requests to the Claude API can still link the API's spans to its OpenTelemetry traces. A span is the record of one operation, and the link depends on trace context, which identifies the active span.

**Before.** Without the Anthropic SDK, whether through raw HTTP or some other client, the service injects the active span's trace context into the request headers itself. Here `requestBuilder` is the `HttpRequest.Builder` for the outgoing call:

```java
W3CTraceContextPropagator.getInstance().inject(Context.current(), requestBuilder, HttpRequest.Builder::header);
```

**After.** With the Anthropic Java SDK, the technique is placement. The SDK call runs while one of the service's own spans is current, which yields three levels: the service's span holds the SDK span, and the SDK span holds the API span. `tracer` is the service's OpenTelemetry tracer.

```java
Span span = tracer.spanBuilder("summarize_issues").startSpan();
try (Scope scope = span.makeCurrent()) {
    // Anthropic SDK call
} finally {
    span.end();
}
```

**One setup check.** If the service assembles OpenTelemetry for Java in code, no propagator is registered automatically. Add one on the `OpenTelemetrySdk.builder()` chain:

```java
.setPropagators(ContextPropagators.create(W3CTraceContextPropagator.getInstance()))
```